**Q: New to MCP. What is a "resource"?**

A resource in the Model Context Protocol (MCP) is structured access to information that an MCP server exposes. The data can come from files, APIs, databases or any other source an AI needs in order to understand context. The AI application retrieves the resource and supplies it to the model as context.

Resources are passive and read-only, which separates them from MCP tools, the functions that the model calls to take actions. In a travel planner, for instance, resources could include the user's calendar data, a passport document, travel preferences, previous itineraries and a weather forecast. The application fetches these so the model can check availability and follow the user's preferences.